Someone who wants to look after data in the Carta CRM by holding a conversation with Claude can find a plugin for that purpose among the marketplace listings on claude.com. The conversational management runs via the Carta CRM MCP Server. The plugin shares its name with the system it manages and appears in the Claude marketplace as Carta CRM.